Late on a Friday, a DevOps contractor for a publishing house finds a failed Claude API request in a job log. The status is 400, and she first suspects a typo in the request until she reads the error code: `org_api_key_limit_exceeded`.

This Claude API error code comes with HTTP status 400 and means that the organization has reached its limit of active API keys. The error has a `details` field, which is an `OrgAPIKeyLimitExceededErrorDetails` object carrying the same code:

```
error_code: "org_api_key_limit_exceeded"
details: OrgAPIKeyLimitExceededErrorDetails
  error_code: "org_api_key_limit_exceeded"
```

The limit in question belongs to the organization and counts active keys. A separate code, `workspace_api_key_limit_exceeded`, covers a workspace's limit and also uses status 400, so she has her job match on `error_code` to report which limit was reached.